# Field notes: awkward reference files in the anthropics/healthcare fraud-detection skill

The fraud-detection skill in Anthropic's anthropics/healthcare repository loads reference files into DuckDB tables with `read_csv`. The `ingest.opts` differ between tables because each file has its own quirk.

**`mue`.** Row 1 is a quoted AMA copyright cell that spans several lines and is encoded in Latin-1. The header sits in row 2 and has an embedded newline in `"HCPCS/\nCPT Code"`. The options are:

```
opts: {skip:2, encoding:'latin-1', strict_mode:false, columns:{…}}
```

A `select` then parses the `mai` integer out of strings like `"2 Date of Service Edit: …"`.

**`ptp`.** The data is tab-delimited under a 6-row banner header, and it ships as 4 files, two ending in `.TXT` and two in `.txt`. One glob matches both spellings:

```
glob:"*.[tT][xX][tT]"
opts:{skip:6, delim:'\t', columns:{…}}
```

Ingest happens only on the fourth file, f4, so that every part is present.

**`pfs`.** A 10-row title and copyright preamble comes before 32 positional columns. The skill sets `opts:{skip:10, all_varchar:true}` and uses a `select` to project the roughly 10 columns that detectors use.

**`aoc`.** The file is fixed-width with no delimiter at all. Here the fix is a `preprocess` step, a function that runs before ingest and writes a clean headered CSV. `fixedWidthToCsv(…)` produces `aoc.csv`, which plain `read_csv` loads. In `fetch-reference.js`, this is the route for any `zip` source that is fixed-width or otherwise not CSV.

**`leie`, `article_x_*`, `lcd*`, `ncd_*`.** These have a clean header in row 1 and need only `read_csv(header=true)`.